A wind-farm operator's internal dashboard shows an "expires on" date beside each Claude transcript, computed as the creation date plus six years. That single constant is wrong for part of the data.

The Compliance API, whose session endpoints serve Claude Enterprise organizations, has two session families with different retention defaults. Local sessions run on users' machines, such as Claude Code in the terminal. Their transcripts are kept for 6 years by default. A finite custom conversation retention period set by the organization replaces that default, and organizations with HIPAA readiness enabled get 30 days.

Remote sessions, such as Cowork in the cloud and Claude Tag, have no default retention period. The dashboard should compute a date only for local sessions, using the rule that applies to the organization. Remote transcripts can still disappear through deletion events, for example when the chat that started a cloud session is deleted.